The startup log of a self-hosted Claude Managed Agents server shows whether the email settings are in use. Search it for this text:

```text
risk detection digest email: on
```

Finding it confirms that the servers picked up the `mail` configuration that risk detection relies on to send alerts about high-risk sessions and paused agents.